**Reference: what Workato customers do with Claude, by department**

Workato lets its customers connect Claude to their business systems through MCP servers, connections that give an AI agent access to business data. Anthropic's Workato case study reports use in four functions.

**Sales and revenue operations.** These teams have Claude summarize account activity, update CRM (customer relationship management) records, and prepare quotes and proposals in real time.

**IT service management.** Claude-powered agents handle service tickets and run basic diagnostics, then escalate to humans. The case study says this significantly reduces response times.

**Finance.** Teams validate invoice data and move approved transactions into their ERP (enterprise resource planning) system, which saves hours of manual data entry.

**HR.** Departments manage routine requests like PTO (paid time off) approvals, onboarding steps and employee data lookups.

**Scale of adoption.** Over eight months, Workato customers created more than 800 custom MCP servers, and the last month of that period alone accounted for 150+ of them.

**What executives said.** Laurent Farci, Chief Information Officer at .monks, said that "MCP is quickly becoming the standard for how AI works with corporate applications." He added that Workato already orchestrated critical processes at his company, from sales opportunity management to employee onboarding and IT project management. Angela Stewart, Vice President of Enterprise Solutions at Nasdaq, described MCP as "the universal bridge between AI and enterprise action."